`Interrupt` is a Claude Code hook event, meaning a moment at which a hook can fire. It was added in version 2.1.335 (December 3, 2026). The event fires when a turn is interrupted, and it reports the origin of the interruption as one of three: a person, another session or the system.